Beatriz, a QA lead, distrusts automated reviewers that claim a bug exists without showing it. She wants each claimed bug checked by a test run that her own code performs, and her teammate asks whether the same design exists outside the hosted runtime.

In the Claude Managed Agents cookbook `CMA_review_pull_requests.ipynb`, which finds, proves and fixes bugs in a pull request, each bug is proved through a custom tool. The developer's own code answers that tool with a clean test run, so the proof comes from Beatriz's side rather than from the agent's assertion. For her teammate, the Agent SDK version of this cookbook is `pr_review_crew.ipynb`. The full app is in the `pr-review-crew` folder of the `anthropics/claude-quickstarts` repository, at https://github.com/anthropics/claude-quickstarts/tree/main/pr-review-crew. Beatriz can study either notebook or look at the complete application.